**Q: My MCP client reads one URI and grabs the first item of `contents`. One URI in, one item out, so that's safe, isn't it?**

That shortcut can drop data. Under the Model Context Protocol (MCP) 2026-07-28 specification, a server MAY return multiple resource contents in response to a single `resources/read` request, which is the call that retrieves a resource's contents by URI.

A directory is the typical case: when a client reads a directory resource, the server could return the contents of several files in one response. The result's `contents` field is an array, so have your client go through all of its items. Servers are permitted to do this but not required to, so a response with a single item is also valid.